Holding a username and password for a service? On a Claude Tag Bundle, that becomes a `basic` credential. A token or API key that rides in an HTTP header becomes a `bearer` credential, and there the bare secret isn't enough when the header uses a scheme. Each entry in the `headers` list of `auth` pairs a `name` with the complete `value`, such as `Bearer <secret>`. In Python, one entry reads:

```python
{"name": "Authorization", "value": f"Bearer {secret}"}
```

Both types are added with the beta Claude Tag API, which is limited to Claude Enterprise organizations.